`configRecheckIntervalMinutes` ("Configuration re-check interval") is an integer key in Claude Desktop's managed configuration, available since version 1.46388.1. It sets the minutes between the running app's checks for a changed managed configuration. Values from 2 to 30 are accepted, and the default, also used when the key is blank, is 10 minutes. A change that needs a restart starts the countdown set by `relaunchEnforcementHours`, the key that gives users a number of hours to keep working before they restart.